Six settings can be written to an `ant` CLI profile from the command line on Claude Platform. A profile is the name under which the CLI keeps a sign-in. The workspace is written as `workspace_id`, the organization as `organization_id`, and the base URL for API requests as `base_url`. The remaining three are `scope`, `client_id` and `console_url`. All six are keys of `ant profile set`:

```bash
ant profile set base_url https://api.anthropic.com --profile work
```